A museum's audio-guide team has Claude write a short script for each exhibit through the Claude API. One script opens with a greeting, the next is a bulleted list, and a third is a long essay. The team wants them all to look alike.

Claude Platform offers four prompting techniques for more consistent responses:

- **Specify the exact output format**, using JSON, XML or a custom template.
- **Prefill the response**, which means writing the start of the `Assistant` turn yourself. This is not supported on Claude 4.6 and later models or on Claude Mythos Preview.
- **Constrain with examples** of the output you want, which is more effective than abstract instructions.
- **Ground answers in retrieval.**

A template plus a sample script suits the audio guide. If the scripts had to arrive as JSON that follows a schema, structured outputs would be the choice, unless the team needed more flexibility than a schema allows.